# How `/pre-meeting` treats different data sources

The `/pre-meeting` skill in Anthropic's Claude for Financial Advisors plugin numbers the systems it draws on for a client review document. Its default, once the household's identity is confirmed, is to pull from everything connected in parallel, so that a slow or absent system harms only its own part of the document. Several cases depart from that default.

| Case | Treatment |
| :--- | :--- |
| Source with no overlap | Read by a `source-extract` subagent in the parallel pull |
| Source whose systems overlap | No read of the shared data, dispatched or inline, until the advisor names the book of record |
| Custodian (source 3), not connected | Unnamed in the announcement before the pull, in lists of what was searched, and in the document |
| Research platform (source 9) | Sent as a `research-read` dispatch, not `source-extract` |

The book of record is the system the advisor picks when more than one holds the same facts. If the advisor picks the custodian, the portfolio system (source 2) gets a narrowed read that never requests balances or a household total for reconciliation. Where that portfolio system is also an alts (alternative investments) platform, the answer releases three reads: the custodian's shared-group read, the narrowed portfolio read, and the held-away alts check's read of the same platform.

Silence about a missing custodian has one exception. Asked what it would need from the advisor, Claude lists the custodian as optional and says what it adds.

Research timing depends on where the topic came from. An advisor-named topic goes out in the same message as the main pull, and an open book-of-record question delays it until the overlapping reads leave. A topic discovered by the pull is dispatched after the pull returns.